**Q: Can a single Claude Code subagent have a smaller auto-compact window than everything else?**

Yes, on Claude Code v2.1.296 or later. The frontmatter field `autoCompactWindow` lowers the auto-compact window for the one subagent whose file contains it. Give it a token count, and keep that count at `100000` or above.

```yaml
---
name: repo-auditor
description: Audits a large repository and reports what it finds
autoCompactWindow: 100000
---
```

This example uses the smallest allowed value. The field is optional, and its purpose is to bring the window down for that subagent. Spell it exactly in camelCase, because Claude Code ignores an unrecognized field name without reporting an error.